**Reviewing a dependency update that touches only type annotations**

During review of an Anthropic PHP SDK update, a developer sees more precise type annotations and asks whether a breaking change slipped through. By the package's own rules it did not. The library keeps to semantic versioning conventions, known as SemVer, yet treats better annotations of this kind as non-breaking, as they are non-runtime. The annotations in question are the SDK's PHPDoc type definitions.